**`session.id` span attribute**

`session.id` is an attribute that Claude Agent SDK spans (beta) carry by default. Filtering on it in your backend displays several `query()` calls against the same session as one timeline. Claude Code leaves the attribute out if `OTEL_METRICS_INCLUDE_SESSION_ID` is set to a falsy value. There is an exception of sorts on Claude Code v2.1.300 or later: the main session's spans include the session ID in `gen_ai.conversation.id` even with that variable off.